Dynamic interpolation in the prefix is a pattern that a Claude API cost profile searches for in request-building code. The prefix is the system prompt plus the tool schemas, and dynamic values are those that vary, such as timestamps and request IDs. The profile records whether any such value is written into either part. In the same pass it notes how large the system prompt and the tool schemas are overall.